A 58.6% drop in token usage, 122,392 tokens in all, was the result when a tool-using support agent worked through the same 5 tickets twice in a Claude Cookbook example dated November 24, 2025. Total usage fell from 208,838 to 86,446 tokens, and nearly all of the difference was input, which went from 204,416 to 82,171. The second run summarized and cleared its history twice. The feature responsible was SDK-based automatic context compaction, configured through `compaction_control` in the Anthropic Python SDK (0.74.1 or newer). It targets older models or cheaper summarization, while Opus 4.6 users are pointed to server-side compaction.